`FeatureEnabled` and `OutboundWebIdentityFederation` appear in two messages during Claude Platform on AWS setup, and both are easy to handle. When `aws iam enable-outbound-web-identity-federation` answers with `[ERROR] (FeatureEnabled) ... already enabled`, the account already has the setting on and setup can proceed. When the first sign-up submission shows "Sign-up failed: Failed to enable OutboundWebIdentityFederation", click **Continue** again, since the IAM enablement can take a moment to take effect.